Seven days is how far back a Claude Code usage report reaches when the user names no period. A user who wants a different span can pass one, for example `24h`, `30d` or `all`, and Claude is instructed to follow that request instead of the default. Covering all time means leaving the range option off the analyzer command entirely. These rules belong to Anthropic's session-report skill, whose bundled analyzer `analyze-sessions.mjs` takes the window through the `--since` option, with `--since 7d` as the skill's standard value.